Additional internal limits on schema complexity operate alongside the three published limits for structured outputs on Claude Mythos Preview and models numbered 5.5 or lower. The published ones, each measured across a single request, are:

| Limit | Value |
| --- | --- |
| Tools with `strict: true` | 20 |
| Optional parameters (not listed in `required`) | 24 |
| Union-type parameters (`anyOf` or type arrays) | 16 |

This table is therefore not the complete set of constraints. A request has to satisfy the internal limits as well as these three numbers.